**Two sources of system context in Claude Managed Agents**

An agent in Claude Managed Agents, a beta feature, can get system-level text from two places. The top-level prompt comes from the agent definition, through the field named `system` (C# and Go: `System`; Ruby: `system_`). Guidance added during a session arrives differently: the server attaches it to the session's system context as an appended turn with `role: "system"`, leaving the top-level prompt unreplaced. The event that produces this appended turn, on models that support it, is `system.message`.